**`✘ Blocked by enterprise managed policy` status**

`✘ Blocked by enterprise managed policy` is a Claude Code status for an MCP (Model Context Protocol) server that one of your organization's policies refuses. Your administrator can tell you which policy is responsible. Not every blocked server carries this label. One that is blocked by an allowlist, a denylist, or another restriction in managed MCP configuration is hidden from both `claude mcp list` and `claude mcp get` instead.